**Q: What's different about beta user profiles in the C# SDK since 13.18.0?**

On 2026-12-07, version 13.18.0 of the Anthropic C# SDK aligned the beta user profiles resource with the generally available one. It stopped sending a beta value by default and took on the same fields as the generally available resource, with `policy_attestations` as an extra. The enrollment URL method stayed.

The additions in that release were:

- eligibility list methods to list, retrieve and download, along with typed errors for them
- `programs`, `enforcement_status` and `enforcement_actions`
- a filter on enforcement status for listing user profiles

Reading or writing `policy_attestations` requires you to pass the beta value `platform-efs-attestation-2026-11-05`; the eligibility list methods send it on their own.